**Four JWT-SVID claims and the failures they explain**

When a workload under Idira Secure Workload Access (SWA) calls the Claude API through Workload Identity Federation, it trades a JWT-SVID for an Anthropic access token. The JWT-SVID is a short-lived JSON Web Token that carries the workload's SPIFFE ID. A rejected trade surfaces as a `401` `authentication_error`, and the specific reason is listed on the **Authentication events** tab of the Claude Console. The reasons below trace back to the token's issuer, subject or lifetime, and the audience is a fourth value to check.

**Issuer (`iss`).** This should be the issuer URL registered with Anthropic. On `jwt_issuer_mismatch`, check whether `iss` is the SWA trust domain's issuer URL. If it is, copy it into the federation issuer's `issuer_url` character for character, keeping any trailing slash. A second reason, `jwt_kid_not_in_jwks`, calls for confirming that the rule's issuer holds the SWA URL rather than the Kubernetes cluster's. With a correct URL, key rotation and caching are the next subject to investigate.

**Subject (`sub`).** This should be the SPIFFE ID that the federation rule matches. For `match_subject_prefix`, update the rule's `subject_prefix` to fit `sub`, provided that `sub` belongs to your workload or its spiffe-helper.

**Audience (`aud`).** It should contain `https://api.anthropic.com`. A token without that value has to be requested again with the Anthropic audience.

**Lifetime (`exp` minus `iat`).** Expect `3600` seconds or less, unless the issuer's maximum was raised. The reason `jwt_lifetime_too_long` has two remedies: reduce `jwt.token_ttl` on the trust domain, or raise the issuer's maximum lifetime in the Claude Console.